`files.store.backend: s3` makes a self-hosted Claude Managed Agents server keep Files API contents in Amazon S3. This value needs `store.backend: postgres`. The bucket's name goes in `files.store.s3.bucket` (`CMA_FILES__STORE__S3__BUCKET`), which has no default. The bucket's AWS Region goes in `files.store.s3.region` (`CMA_FILES__STORE__S3__REGION`). That key falls back to the value of `AWS_REGION`, and it becomes required when the variable isn't set.